The optional parameters limit for structured outputs on Claude 5.5 and earlier models, including Claude Mythos Preview, is 24 per request. An optional parameter is any parameter not listed in `required`. The count is a combined total over all strict tool schemas (tools with `strict: true`) and JSON output schemas in the request. Four strict tools with six optional parameters each, for example, reach the limit.